**No turn was edited, yet a thinking block fails**

An engineer audits truncation, prompt rendering and tool lists in a Claude Fable 5.1 integration and finds nothing that rewrites history, but the preserved-thinking check (the Claude API's comparison of a thinking block's signature with the conversation sent) still rejects a block. One remaining explanation is that the block belongs to a different conversation, loaded because sessions are keyed wrongly. Making history append-only will not help in that case; fixing the key will. The API labels this failure `kind=unrelated` / `pattern=foreign_prefix`.